The client ID of an App Attest app integration links an iOS or macOS app to its registration in the Claude Console. It has the form `clid_...` and appears on the integration's **Overview** tab. After copying it, the developer passes it to `.appAttest(clientID:)` in the Claude for Foundation Models Swift package, which is in beta. In this Swift fragment, the string is a placeholder for the real value:

```swift
.appAttest(clientID: "clid_...")
```